The model picker in the Claude apps lets a user return to Claude Sonnet 5.6 or Claude Sonnet 5.5 at any time after an automatic model switch, in which a flagged request was re-run on a fallback Sonnet model. Switching back may trigger the same safeguards again if the original request is still part of the conversation. Editing the previous message before retrying often helps. The fallback model also has its own safety systems, and if it blocks the request as well, the user can edit the message and retry.